**On my Mac, `allowWrite: ["/work/*"]` in srt can only ever allow what the pattern matches, can't it? A single star doesn't cross slashes.**

As a pattern it allows only what it matches, but that is not the only possible reading. Anthropic Sandbox Runtime (srt) also reads such an entry as the path it spells if that path exists, and on macOS an allow that is also the name of a path allows everything beneath that path.

Under `allowWrite: ["/work/*"]`, a command can create a folder named `*` in `/work`, or rename one to that. From the next command on, everything in that folder can be written. The same applies under `allowRead`: everything in the folder becomes readable, whatever a `denyRead` pattern covers there.